Two small details are easy to drop when retyping the command that prints the certificate authority (CA) fingerprint on a Helm install of a Claude Enterprise MCP tunnel. One is the decoding step, `base64 -d`, which sits ahead of `openssl x509`. The other is the backslash before `.crt` in the selector `-o jsonpath='{.data.ca\.crt}'`. Here is the full command, for release 3.0.0 or later when you haven't supplied your own server certificate:

```bash
kubectl -n mcp-tunnel get secret mcp-tunnel -o jsonpath='{.data.ca\.crt}' | base64 -d |
  openssl x509 -noout -fingerprint -sha256 | cut -d= -f2 | tr -d : | tr A-F a-f
```